`edr_vendor_id`, `edr_vendor_verified`, `edr_package_sha256` and `edr_root_kind` can appear on both the completed and failed EDR (endpoint detection and response) install events from Claude Desktop. In order, they give the vendor that Claude's virtual machine (VM) says signed the package, whether the VM says a signature check backs that vendor ID, the SHA-256 of the VM's copy of the package as the VM reports it, and which of the VM's key lists matched the signature, `production` or `test`. `edr_signature_expires_epoch_s` belongs to the completed event and holds the expiry the VM states for the signature, in Unix seconds.